**Risk tiers in the ai-governance-legal profile: how many, and who approves each?**

The practice profile template used by the ai-governance-legal plugin in Anthropic's claude-for-legal repository sets out three AI governance risk tiers. The approval paths are placeholders, to be filled in with the company's real ones.

| Tier | Placeholder approval path | Example use cases |
|---|---|---|
| Standard | Team approval or department head | Internal productivity tools, assistive drafting |
| Elevated | Legal or privacy review required | Customer-facing AI, HR use cases, data-heavy tools |
| High | C-suite or board level | Consequential automated decisions, biometric uses, new AI product launch |

The tier table appears under "Governance tiers" within the profile's use case registry section.